**Which install command does the content moderation example need?**

Before running Anthropic's worked example of checking content against a written policy, you need its Python dependencies in place. For standalone use, two packages are installed, `anthropic` and `python-dotenv`:

```bash
pip install anthropic python-dotenv
```

If you are working inside the whole repository, go to the repo root and use uv instead:

```bash
uv sync --all-extras
```

Both commands come from the README of "Content policy enforcement with Claude", found at `capabilities/content_moderation` in the claude-cookbooks repository on GitHub.